New turns can continue while the Claude API writes a summary in the background. Send them with the complete history, and leave every previously sent part exactly as it was. This is the expected handling of the interval between sending `"compaction": {"type": "summarize"}` and receiving the signed `compaction` block, in the on-demand compaction beta `compact-2026-09-04`.